**Q: I'm assuming that if I ask the Kepler plugin in Claude to build a financial model, I only get numbers in the chat and have to rebuild the spreadsheet myself. True?**

No. For model requests, the Kepler plugin for Claude returns downloadable Excel workbooks in addition to its sourced figures, according to its marketplace listing. The example request the listing gives is "build a 3-statement model for NVDA." A prompt like that falls under model building, so the output includes a workbook file you can download. The listing ties the workbooks specifically to model requests. It also says Kepler traces every number it returns back to the source document, page and line item, drawing on SEC filings, earnings transcripts and market data.